A team that needs a DPIA for a supervisory authority needs a more formal document than an internal Privacy Impact Assessment (PIA), one that carries specific regulatory requirements. That distinction is drawn by a skill in Anthropic's `claude-for-legal` repository, which places the regulator-facing DPIA outside its scope and writes only the internal assessment. The skill is `pia-generation`, found in the `privacy-legal` plugin.